# Briefing: what `/pre-meeting` may leave in your analytics library

**For:** advisors using Anthropic's Claude for Financial Advisors plugin with a portfolio analytics platform such as BlackRock Advisor Center.

**A save is permanent from the plugin's side.** The plugin has no tool that deletes a saved portfolio, so the `/pre-meeting` skill instructs Claude to ask before the first save and to write only with your agreement. You are asked once per conversation. Having agreed, you will not be asked about later saves in that conversation, but each one is named in the closing message.

**Expect the library to grow.** The saved portfolio is the ground truth behind the figures in that prep document. Since the platform is not a system of record and its portfolios are meant to be point-in-time artifacts, the skill regards one per prep as intended behaviour, not a mess.

**Only your book goes in.** The write may carry holdings from your portfolio platform, holdings from the custodian where the custodian supplies the shared figures, or an upload or paste you provided. A proxy or exclusion that you named for a position that wouldn't resolve may be applied. Sample, stand-in and illustrative positions are ruled out under the household's name or any other, and clear labelling does not change that. If none of the household's own holdings are in hand, the skill omits the analytics and says so.

**Declining leaves no trace in the document.** When the analytics are left out because you did not agree to a save, the Data Note, Executive Summary and Portfolio Review say nothing about it; a note there would imply an outstanding item where none exists. The reason appears in a single line of the chat close, which tells you the analytics need a saved portfolio and what agreeing would do.